The **Issuer URL** field in Claude Tag's **Connect an authorization server** dialog, part of **Federated agent access**, takes one of two things: an HTTPS URL on the same host as the token endpoint, or nothing at all. The token is only ever presented to that authorization server, so the token's audience must name that server. A value that breaks the rule produces "The issuer URL must be an https URL on the same host as the token endpoint. Leave it empty to use the token endpoint as the audience."